**`memory_store.json` and its permission error**

`memory_store.json` is the file written by the memory system in Anthropic's Python Agent SDK workshop (anthropics/agent-sdk-workshop). It lives in the same directory as the code. When the repository has been cloned into a read-only location, the write cannot succeed and the agent reports "memory_store.json: Permission denied". The quick fix, run in the repo root, is:

```bash
chmod -R u+w .
```